**Is comparing an event type to a raw string really the recommended way now?**

*It feels like a step backward. I keep hunting for a renamed `AgentMessage` enum member in C#.*

There is no renamed member to find. For Claude API version `2026-10-21`, a required `Type` with one possible value has no enum, so code that reads it compares the string. In C# SDK v13, this replaces the check against `BetaManagedAgentsAgentMessageEventType.AgentMessage` on the beta Managed Agents event:

```csharp
if (message.Type.GetString() == "agent.message") { }
```

Go SDK v2 responses are compared with the string too. If your aim in C# is to tell the variants of a union apart, stay with its `TryPick*`, `Switch`, and `Match` methods, which did not change.